The MCP Governance Working Group sets the governance framework that every Working Group and Interest Group in the Model Context Protocol project inherits. The framework includes the charter template, decision rights, and meeting requirements. The group's role stops at the framework: each group runs its own meetings, prioritisation, and member coordination. Interest Groups route their governance questions to the Governance Working Group.